**What's the point of hooking up Ramp or Expensify if my ledger already lists expenses?**

A ledger shows how spending was coded, and that can differ from what was actually spent. The month-end-prep skill in Anthropic's small-business plugin uses Ramp and Expensify for card and expense detail, which, in the skill's words, "closes the gap between what was spent and what was coded." With one of them connected, Claude has the card and expense records to set against the ledger's entries during the month-end close. They are additional sources mapped in `reference/v2_sources.md`, so the close sequence and the close packet stay the same. The ledger, whether QuickBooks, Xero, NetSuite, MYOB or Zoho Books, remains the system that holds the books.